# Worked example: a commit-message Skill

A team wants Claude to write commit messages in its house style, so it creates an Agent Skill, a `SKILL.md` file of instructions that Claude loads when relevant. The first draft describes the style in prose only. Commit messages are a case where quality depends on seeing samples, so the team switches to the examples pattern: input/output pairs like those used in ordinary prompting. Compared with description alone, such pairs give Claude a clearer picture of the style and the amount of detail wanted.

````markdown
## Commit message format

Generate commit messages following these examples:

**Example 1:**
Input: Added user authentication with JWT tokens
Output:
```
feat(auth): implement JWT-based authentication

Add login endpoint and token validation middleware
```

**Example 2:**
Input: Fixed bug where dates displayed incorrectly in reports
Output:
```
fix(reports): correct date formatting in timezone conversion

Use UTC timestamps consistently across report generation
```

Follow this style: type(scope): brief description, then detailed explanation.
````

Each output has a short first line and a detail line below it. The closing sentence is a one-line style rule that names the shape the pairs demonstrate.

The team also considered the template pattern, in which a Skill provides a skeleton of the output format, as strict or as loose as the author needs. A template lays out structure with placeholders. Here the team cared about wording and detail, which the filled-in samples display.

Before finishing, the team checks its vocabulary. The Skill says "commit message" everywhere and never swaps in a synonym, because one term per concept helps Claude parse and follow the instructions.